A real-time dashboard of Zoom meeting activity that should run without an exposed endpoint is the case that the Zoom plugin for Claude assigns to WebSockets. Its event-subscription guide, in the anthropics/knowledge-work-plugins repository, lists the trade-off as low latency at medium setup complexity, with events arriving at account level. The matching low-latency monitoring sequence starts with the `zoom-rest-api` skill to retrieve the meeting and continues with the `zoom-websockets` skill, where the WebSocket events are filtered.